**Q: I thought any workspace could be converted to Enterprise Frontier Safeguards after the fact. Does that hold for our older ones on Legacy ZDR?**

It doesn't. For a workspace that already exists on **Legacy ZDR** (Legacy Zero Data Retention), the Claude Console won't let you pick the **Enterprise Frontier Safeguards** card.

An organization with a Legacy ZDR arrangement needs a new workspace for Enterprise Frontier Safeguards (EFS), and the card has to be selected during creation of that workspace. On Claude Platform on AWS, where EFS is in beta, add your bucket and see it pass **Test setup** beforehand, because you also select the bucket while creating the workspace.